Months after setup, a general counsel cannot remember what she told the litigation-legal plugin about her team and habits. She wants to see what is on record before deciding what needs updating.

Running `/litigation-legal:customize`, a skill in Anthropic's claude-for-legal repository, gives her that view. After reading her config, Claude is instructed to list the practice profile as a grouped map with a one-line summary of each current value. There are ten groups:

1. Company / who you are
2. Practice role
3. Side
4. Risk calibration
5. Landscape
6. House style
7. Severity vocabulary map
8. People
9. Workflow
10. Integrations

The map comes before any edit, so she chooses with the current values in front of her. The skill then asks: "What would you like to adjust? Pick a section, or describe the change in your own words."